**Q: I added a `policyHelper` entry to our managed settings an hour ago and open Claude Code sessions haven't picked it up. When does it kick in?**

At the next launch. Most managed settings changes reach a running Claude Code session without a restart, but a new or changed `policyHelper` entry is an exception, so waiting won't help the sessions that are already open.

One more condition can delay it. If server-managed settings (the policy Claude Code fetches from the claude.ai admin console or a self-hosted gateway) shadow the helper at that launch, the helper doesn't run yet. It runs as soon as a fetch reports that those server-managed settings have been removed.